# Questions and answers about Get Project Usage in the Claude API

**Who can call it, and what comes back?**
`GET /v1/organizations/analytics/projects` is open to organizations on a Claude Enterprise plan, using an API key scoped `read:analytics`. It returns activity per project for a given day, sorted by project ID by default and paginated with a cursor.

**How many rows fit on a page?**
The default is 100, and `limit` accepts any value from 1 to 1000. To continue, copy the response's `next_page` value unchanged into the `page` parameter. A null `next_page` means there are no more results.

```bash
curl -G https://api.anthropic.com/v1/organizations/analytics/projects \
    -d starting_date=2026-06-01 \
    -d limit=1000 \
    --data-urlencode "page=$NEXT_PAGE" \
    -H 'anthropic-version: 2026-10-21' \
    -H "Authorization: Bearer $ANTHROPIC_API_KEY"
```

**That request omits `ending_date`. What if midnight passes while paging?**
The range stays the same. A missing `ending_date` defaults to today, resolved once for the first page and reused through the pagination sequence. When supplied, it is a UTC date in YYYY-MM-DD format that is excluded from the range, valid only with `starting_date`, no later than today and within 366 days after `starting_date`.

**What is a session?**
It is the project chat or a thread. `distinct_session_count` tallies those that made at least one request to Claude, ignoring failed or cancelled requests unless their list price is above zero. On aggregated rows where a distinct count cannot be computed, it is null. `message_count` measures something else: the messages users sent in the project on the requested day.

**Can I see who created a project and when?**
Yes, if the creation was recorded; otherwise both fields are null. `created_at` gives the time in RFC 3339 format. `created_by` contains `type: "user_actor"`, the creator's `email_address` and a tagged `user_id` (`user_...`), and it also turns null once that account no longer exists.